A marketing agency routes Claude records to two reviewers, one for Microsoft apps and one for Google apps. The routing script sends anything labeled only as an office session to the Microsoft reviewer, who starts receiving conversations that look like Google Sheets work.

The label in question is `product_surface` on a local session in the Compliance API, available to Claude Enterprise organizations. Values with a suffix, such as `office_agents/word` or `office_agents/google_sheets`, name the app. Bare `office_agents` means the app was not recorded, and the session may come from Claude for Microsoft 365 or from a Claude add-in for Google Docs, Google Sheets, or Google Slides. No other field in the response resolves it, so assuming Microsoft is wrong.

In Python, give it a separate queue:

```python
if session["product_surface"] == "office_agents":
    queue = "app_unknown"
```